**Q: I added `structuredContent` to my TypeScript tool's return value, and now Claude doesn't seem to get the summary sentence in my text block. I assumed it would receive both. Bug?**

That's the intended behavior of the Claude Agent SDK. `structuredContent` is the optional JSON object a tool result can carry next to its `content` array. When a TypeScript `tool()` handler succeeds and that object is non-empty, Claude receives the JSON in place of the result's text blocks. It replaces them; it isn't added to them.

Image blocks and resource blocks are treated differently: Claude still receives those along with the JSON. If your summary sentence needs to reach Claude, include it as a field inside the `structuredContent` object.